`apierr.DumpRequest(true)` yields the serialized HTTP request behind a Claude API error in the Anthropic Go SDK, and `apierr.DumpResponse(true)` yields the serialized HTTP response. Both are called on an `*anthropic.Error`, the type returned for non-success status codes, so the error must first be matched with `errors.As`. Converting each result with `string(...)` makes it ready to print.

```go
var apierr *anthropic.Error
if errors.As(err, &apierr) {
	println(string(apierr.DumpRequest(true)))
	println(string(apierr.DumpResponse(true)))
}
```